**Webinar registrant operations in the Zoom Meetings API**

`webinarRegistrants` lists a webinar's registrants and `webinarRegistrantCreate` adds one, both at the same collection path. `webinarRegistrantGet` and `deleteWebinarRegistrant` act on a single registrant identified by `registrantId`, while `addBatchWebinarRegistrants` performs batch registration on a separate path. These Zoom Meetings API operations are listed in the Zoom plugin of Anthropic's knowledge-work-plugins repository.

```
GET    /webinars/{webinarId}/registrants                 webinarRegistrants
POST   /webinars/{webinarId}/registrants                 webinarRegistrantCreate
GET    /webinars/{webinarId}/registrants/{registrantId}  webinarRegistrantGet
DELETE /webinars/{webinarId}/registrants/{registrantId}  deleteWebinarRegistrant
POST   /webinars/{webinarId}/batch_registrants           addBatchWebinarRegistrants
```